**Surely an agent finishes more tasks successfully than a rigid workflow, since Claude can adapt as it goes?**

It's the reverse. Claude agents have a lower successful task completion rate than workflows. An agent, where Claude is handed basic tools and forms its own plan, is more flexible and can take on a wider variety of tasks, but that range is a separate matter from how often a task is completed successfully.

A workflow is a predefined series of calls to Claude for a known problem. It lets Claude focus on one subtask at a time, which generally raises accuracy, and its execution is more predictable and reliable. For a task whose steps you can picture ahead of time, the workflow is the recommended pattern.